Roughly 10 minutes without network access, on a machine that stays awake, is enough to end one kind of Claude Code Remote Control setup. In server mode, Claude Code stops trying at about that point, and the `claude remote-control` process quits, so you need to start the server again. An interactive Remote Control session handles the same outage differently: it keeps retrying until its terminal shows a failure.